# Two sessions in the docker-memory demo, in order

This timeline follows a preference through Anthropic's claude-quickstarts docker-memory demo, which runs each managed-agent session in its own Docker container with a memory store attached.

**The poller is waiting.** On the host, `start.sh` has exec'd `ant beta:worker poll --on-work on-work.sh`, using the environment ID from `claude-lock.json` and the environment key from `.env`.

**The first session is created.** In another terminal or on another machine with the same `claude-lock.json`, the IDs are read with `jq`, for example `jq -r '.resources["./agents/memory-demo.md"].id' claude-lock.json`, and passed along:

```sh
ant beta:sessions create --agent "$agent" --environment-id "$environment" \
  --resource "{type: memory_store, memory_store_id: $store, access: read_write}" \
  --initial-event "{type: user.message, content: [{type: text, text: 'Remember that I indent with tabs, 3 wide.'}]}"
```

**The work item is claimed.** `on-work.sh` reads the item's per-session `secret` from stdin and starts an attached `--rm` container holding only that secret. An item with no secret is refused. Extra `docker run` flags come from `SANDBOX_DOCKER_RUN_ARGS`.

**The container works and exits.** It downloads the store to `/mnt/memory/<store-slug>`, serves tools, and syncs memory edits back during the session. The server retains the memories, so losing the container loses none of them.

**The second session asks.** The same command runs with `text: 'What do you know about my preferences?'`. A new container downloads the store and the agent answers from it, which shows the memory outlived the first container. The server's copy can be inspected directly:

```sh
ant beta:memory-stores:memories list --memory-store-id "$store" --view full
```

**Something is left on the host.** Only `/workspace` persists, on a per-session volume named `shs-mem-ws-<session_id>`. It is never removed automatically, so volumes of dead sessions are cleared with `docker volume rm`.